**Keeping a `/share` report on your own machine**

In Claude Code v2.1.299 or later, the report that `/share` produces can be written to disk rather than sent to Anthropic. The local archive lands under `~/.claude/feedback-bundles/` and holds both the report and the entire transcript of the session. The switch for this is the environment variable `CLAUDE_CODE_ENABLE_SHARE_BUNDLE`, set to `1`. An organization policy that disables `/share` still holds, and setting the variable does not bring the command back.

```json
{
  "env": {
    "CLAUDE_CODE_ENABLE_SHARE_BUNDLE": "1"
  }
}
```